# Troubleshooting: missing or misleading fields in Claude Compliance API activities

These entries cover parser problems with activities returned by the Claude Compliance API endpoint `GET /v1/compliance/activities`.

**Symptom: some social sign-ins have no `auth_method`.**
On `social_login_succeeded`, `auth_method` gives the method the user authenticated with. It is optional, takes `"social"`, `"unspecified"` or null, and may be absent on activities recorded before the field was introduced. The neighboring `mfa_method` field is optional as well, with values `"not_used"`, `"unspecified"` or null. Read both with a lookup that tolerates absence.

**Symptom: a step-up record lacks `trusted_device_id`.**
Step-up activities report an additional identity check. On both `step_up_authentication_succeeded` and `step_up_authentication_failed`, the `"tdev_..."` identifier of the trusted device appears only for the device key method. A record whose `method` is `"webauthn"` will not have it, which is expected.

**Symptom: subtracting seat counts raises an error.**
A `subscription_quantity_updated` activity records an update to the contracted seat quantity. It always defines `added_seats` and `new_quantity` as numbers, but `previous_quantity`, the quantity before the change, is optional and can be null. Code that computes `new_quantity - previous_quantity` breaks in that case. The number of seats added by the change is available directly in `added_seats`.

**Symptom: one disconnected Slack workspace shows up as an Enterprise Grid organization.**
The parser is probably checking whether `slack_team_id` begins with E. On `slack_workspace_claim_revoked`, a Claude in Slack disconnection, that prefix proves nothing, since some legacy workspaces have E-prefixed team ids. Check `scope` instead: `workspace` means the value is a Slack team id, and `enterprise_grid` means it is an Enterprise Grid org id.